**Q: What changed about sandboxing in Claude Code 2.1.328?**

A: Two behaviors changed. The first involves PermissionRequest hooks. When such a hook rewrites a shell command into a command that is excluded from the sandbox, the rewritten command runs outside the sandbox.

The second is how Claude Code reports a sandbox that can't start. The next sandboxed Bash command is refused, and the refusal says that the sandbox is off for the session. This way of reporting applies unless `sandbox.failIfUnavailable` is set, so configurations with that setting are outside the change.